Interleaved thinking, in Claude API requests that use tools, means the model thinks between tool calls and reasons about every tool result ahead of its next step. How a request gets it depends on the thinking mode. Adaptive thinking (`thinking: {"type": "adaptive"}`), which Claude Opus 5.6 always uses, interleaves with no extra setting. Manual extended thinking, the legacy mode with `type: "enabled"` and `budget_tokens`, interleaves only when the `interleaved-thinking-2025-05-14` beta header is added, and only on models that support the header. Claude Opus 4.6 interleaves in adaptive mode alone.